The `custom-connector` skill in the Claude for Manufacturing plugin works down a seven-tier access ladder, and its main deliverable depends on where it stops. At Tiers 1–6 (vendor MCP, community MCP, scoped API wrapper, read-only database view, Zapier bridge, screen automation) the deliverable is a working connection. At Tier 7 it is an export specification for a scheduled export. The skill also produces a tier decision record, a field mapping document, a credential and scope record, test results against real customer data shown back to the user, and a failure-mode note.